**A move between two Amazon S3 buckets**, made in one save or request, doesn't by itself send new data to Anthropic-managed storage under Enterprise Frontier Safeguards (EFS, beta). It isn't instant, though: new Sealed Safety Data can still reach the old customer-owned bucket for a while. Moving a workspace off EFS is likewise delayed. Keep the old bucket, along with Anthropic's access to it, after making either kind of move.